Five files is the size of the first trial: before a dependency-mapping script touches a whole codebase, its output on those files gets checked by hand. Speed matters too, since the script will run again and again. Once written, it is committed and its map goes to a known path. Code that is vendored, generated or third-party stays out entirely and never counts as a missed dependency. These rules come from `prompts/01-dependency-map.md` in the Claude Code Migration Kit.